**Our UI has an "orchestrate" toggle that users flip constantly. Any prerequisites for doing this on the Claude API without losing the cached prefix?**

There is one to check first: your model and platform must support mid-conversation system messages, meaning system messages placed inside the conversation itself. Anthropic's orchestration mode example relies on them to switch its subagent fan-out mode. One message announces that the mode is on, a short refresher follows every several turns, and an exit notice ends it. Because all of the switching happens in those messages, the top-level `system` field never changes, and the cached prefix stays intact however often your users flip the toggle. Confirm support for your specific model and platform before building on this pattern.